**A slide image or a version to reopen later**

Putting a program's causal chain on a slide calls for an image, while coming back later to click through its assumptions calls for something that can be reopened. For the first need, hover over the chain in the chat and use the options to copy an image. For the second, ask for an artifact. Both choices are available for the interactive theory-of-change diagrams that Claude draws in a conversation.